**Each tool my agent calls takes about two minutes to come back. Does that gap push me toward Claude's 1-hour prompt cache?**

No. A 2-minute gap stays inside the 5-minute cache window, so the cached prefix is still there for the next turn, and you avoid the 1-hour duration's higher write price ($4 USD against $2.50 USD per million tokens on Claude Sonnet 5.5).

Anthropic measured this on Claude Sonnet 5.5 with a 20-issue triage job, three runs per setting. With a 2-minute pause before every turn, the 5-minute setting came in 21% to 24% below the 1-hour setting in each run. With no pauses, it averaged 19% cheaper (3% to 32% across runs), close to the roughly 20% that the write-price difference predicts.